**Where does the Migration to AWS plugin get its prices and service details? Does it call out to anything?**

It connects to two MCP servers, which its listing in the Claude plugin marketplace says are there for enhanced accuracy. The first, AWS Pricing, supplies real-time cost data and has an offline fallback. The second, AWS Knowledge, supplies service documentation, regional availability and architecture best practices. In short, cost figures in the Migration to AWS plugin draw on AWS Pricing, while information about what a service does, where it is available and how to architect with it draws on AWS Knowledge.